Removed is the Model Context Protocol (MCP) feature state for something that has been deleted from the `draft` specification and will be absent from the next revision released as Current. The feature stays documented in the Final revision in which it last appeared. Any implementation that targets that next Current revision must not depend on a Removed feature.